Code that works with Plugin shares through the Claude Platform's beta organization Plugins API cannot refer to a share by its own identifier, because a share has none. Nor can it modify shares through that API, where they are read-only. Both conditions belong to the `BetaPluginShare` object, the record of one share given by a member-owned Plugin's owner. Shares are listed by the ID of the Plugin they belong to:

```
GET /v1/organizations/plugins/{plugin_id}/shares
```